A core facility analyst receives a fresh Visium slide and already holds a model trained on an earlier sample. He would like to bring the new slide into that existing model. For resolVI, the spatial gene expression model in scvi-tools, this is query mapping: transferring a trained model to new data. The procedure appears in the spatial transcriptomics reference of the scvi-tools skill, within Anthropic's Bio-Research plugin in anthropics/knowledge-work-plugins. He loads the sample with `sc.read_visium`, copies `X` into `layers["counts"]`, prepares the query with `prepare_query_anndata`, and then creates a query model with `load_query_data`. Both calls receive the trained model as `reference_model`.

```python
query_adata = sc.read_visium("new_sample/")
query_adata.layers["counts"] = query_adata.X.copy()

model.prepare_query_anndata(query_adata, reference_model=model)
query_model = model.load_query_data(query_adata, reference_model=model)
```